`terraform plan`, run once more after an apply, serves as a check on a configuration that uses the Anthropic Terraform provider (beta). The expected result is `No changes`. If the plan instead proposes changes that you didn't make, report it as a bug in the issues of the `anthropics/terraform-provider-anthropic` repository on GitHub, at https://github.com/anthropics/terraform-provider-anthropic/issues.